Multi-day sessions on real-world codebases became possible with Claude Sonnet 4's 1 million token context, according to a customer statement in Anthropic's announcement of August 12, 2025. The speaker was Sean Ward, CEO and Co-founder of the London-based company iGent AI, who credited the longer context with supercharging his agent's autonomous capabilities. That agent is Maestro, which turns conversations into executable code.